You cannot learn from the error body why a session that ran on a user's machine is unreadable in the Claude Compliance API. An ID that never matched a session, a session under zero data retention, one whose activity has entirely outlived the retention period of the organization that ran it, and one in an organization your key can't read (even under a different parent organization) all look alike. Whether you call `GET /v1/compliance/apps/sessions/local/{session_id}` or `GET /v1/compliance/apps/sessions/local/{session_id}/messages`, the 404 `not_found_error` reads `Local session not found.`